Mike Krieger, co-lead of Anthropic Labs, migrated a Python codebase to 165,000 lines of TypeScript over a weekend. As described in Anthropic's July 16, 2026 article "How Anthropic runs large-scale code migrations with Claude Code," the project involved hundreds of agents, eight phase gates, and three adversarial review rounds. It ended with a final parity check that diffed every command's output against the Python original.